A startup making a language tutoring app sends its model calls through Azure. The product manager asks for two additions: letting learners log in with Claude, and creating a profile record for each learner through the API.

Neither can be set up through Claude in Microsoft Foundry. Signing in with Claude is unsupported on Foundry, and so are the user profile endpoints at `/v1/user_profiles`. Both gaps hold for deployments hosted on Azure and for deployments hosted on Anthropic.

Each has a route outside Foundry. For Signing in with Claude, the startup creates its app in an organization on the first-party Claude API, meaning Anthropic's own API. For profiles, it creates them on the Claude API instead of sending `/v1/user_profiles` calls to the Foundry endpoint.